Owen's coworker published a deployment add-on and sent him an install command. The name after the `@` isn't `claude-plugins-official`, and when Owen browses for the add-on in Claude Code it isn't listed.

The missing piece is a marketplace, which is a catalog of plugins. Claude Code has to know about a marketplace before you can install from it, and adding one is needed only when the plugin isn't in Anthropic's official marketplace. Owen adds his coworker's marketplace once:

```text
/plugin marketplace add your-org/plugins
```

After that, its plugins appear on the **Discover** tab of `/plugin`. He installs one with `/plugin install <plugin>@<marketplace>` in a session, or with `claude plugin install <plugin>@<marketplace>` in his shell. The `<marketplace>` part is the name the marketplace registered under.